A developer who wants the Claude Messages API to summarize older context automatically can control three things: when the summary is written, whether the API pauses afterward, and which prompt produces it. These map to `trigger` (an object), `pause_after_compaction` (a boolean that defaults to `false`) and `instructions` (a string that defaults to `null`). All three sit in a `context_management.edits` entry beside the only required field, the string `type`, whose value has to be `"compact_20260112"`. This feature is threshold compaction, in beta under the header `compact-2026-01-12`.